**Migrating to the Claude Agent SDK: do I have to turn settings loading back on?**

*I'm moving a project from the Claude Code SDK, and a colleague told me the renamed SDK stopped reading settings.json and CLAUDE.md unless you opt in. Do I need to change every `query()` call?*

You don't. Your colleague is remembering a short-lived change. Claude Agent SDK v0.1.0 briefly switched the default of `settingSources`, the option that controls which filesystem settings are read, so that none were loaded. That change was reverted, and the migration from the Claude Code SDK requires no action on this point. Leaving `settingSources` out of `query()` loads user, project, and local settings, CLAUDE.md files and custom commands included, matching the Claude Code CLI.